# Organization settings and analytics in the Anthropic Go SDK (beta)

The Anthropic Go SDK (`anthropic-sdk-go`) groups beta organization administration under `client.Beta.Organization`. A resource is a named field on the client that holds methods, and each method maps to one HTTP request. Four resources show the common patterns.

**RateLimits is list-only.** `client.Beta.Organization.RateLimits.List` takes a `context.Context` and an `anthropic.BetaOrganizationRateLimitListParams`. It sends GET /v1/organizations/rate_limits and returns `*pagination.PageCursor[anthropic.BetaOrganizationRateLimit]` with an `error`. The organization-level resource has no other method.

**ComplianceSettings pairs a read with a write.** Neither method takes an ID argument, and both use the path /v1/organizations/compliance_settings. `Get` accepts `anthropic.BetaOrganizationComplianceSettingGetParams` and sends GET. `Update` accepts `anthropic.BetaOrganizationComplianceSettingUpdateParams` and sends POST. Each one returns `*anthropic.BetaComplianceSettings`.

**IPAllowlist has the same shape.** `client.Beta.Organization.IPAllowlist.Get` reads the allowlist with GET /v1/organizations/ip_allowlist, using `anthropic.BetaOrganizationIPAllowlistGetParams`. `client.Beta.Organization.IPAllowlist.Update` changes it with a POST to that path, using `anthropic.BetaOrganizationIPAllowlistUpdateParams`. The result in both cases is `*anthropic.BetaIPAllowlist`.

**Analytics is a family of list resources.** Under `client.Beta.Organization.Analytics` sit Summaries, Users, Apps.Chat.Projects, Projects, Connectors, Plugins, Skills, Artifacts, Usage, Cost, UsageReport, UserUsageReport and CostReport, among others. Every resource named here has exactly one method, `List`, and that method issues a GET to a path beginning with /v1/organizations/analytics/.

| Resource | Methods | HTTP verbs |
|---|---|---|
| `RateLimits` | `List` | GET |
| `ComplianceSettings` | `Get`, `Update` | GET, POST |
| `IPAllowlist` | `Get`, `Update` | GET, POST |
| Each analytics resource above | `List` | GET |

Of these four, only `ComplianceSettings` and `IPAllowlist` offer a method that writes.